**Tracing a user's pipe back to the singleton in the Zoom Video SDK for Linux**

Reaching one participant's video or share pipe in the Zoom Video SDK for Linux means arriving at Level 4, where `GetVideoPipe` and `GetSharePipe` each yield an `IZoomVideoSDKRawDataPipe`. Those pipes belong to an `IZoomVideoSDKUser` at Level 3. Users come from the Level 2 `IZoomVideoSDKSession`, obtained with `getSessionInfo`, and that level also contains the feature helpers as a separate branch. In the map given by the Zoom plugin's video-sdk skill, all of these descend from the Level 1 singleton, `IZoomVideoSDK`.